A platform engineer reads the list of codebases Claude can reach from Slack, edits it, and writes it back. She knows some access never shows up in the read, and she wonders whether saving her edit silently erases it.

In Claude Tag, Update Bundle Repositories leaves it alone. This beta Organization API call replaces the GitHub repositories granted by a Bundle, the package attached to Slack channels or workspaces:

```
POST /v1/organizations/claude_tag/bundles/{bundle_id}/repositories
```

Access that a read does not return stays as it is. A read omits access to a personal account's repositories and access that Claude's GitHub App cannot use now.

One exception applies. Adding an `owner/*` entry removes access to a repository that Claude's GitHub App no longer reaches in that GitHub organization. If her edit adds such an entry, that unlisted access goes away.